# Where should an instruction go in Claude Code?

Claude Code offers several homes for an instruction, and they differ in who writes them and how binding they are.

| You want | Use |
| :- | :- |
| Claude to remember a preference that you mention in chat | Auto memory |
| A written rule that Claude reads as context | CLAUDE.md |
| An action that must happen at a fixed moment | A hook |
| Text at the system prompt level | `--append-system-prompt` |

**Auto memory** is the notes that Claude keeps for itself. A request such as "remember that the API tests require a local Redis instance" is saved there, not in CLAUDE.md.

**CLAUDE.md** is the markdown instruction file that you control. Say "add this to CLAUDE.md" to have Claude put text there, or run `/memory`, which lists CLAUDE.md, CLAUDE.local.md and other memory locations for user and project scopes. Picking a file opens it in your editor, and picking a user or project CLAUDE.md that doesn't exist yet creates it first. The content reaches Claude as a user message that follows the system prompt rather than as part of it. Claude tries to comply, but strict compliance isn't guaranteed, least of all with vague or conflicting text.

**Hooks** are shell commands that execute at fixed lifecycle events. They apply no matter what Claude decides, which makes them the right choice for anything that must run before every commit or after each file edit.

**`--append-system-prompt`** is a flag that you pass at launch. That timing makes it a better fit for scripts and automation than for interactive work.